The Excel skill (`xlsx`) is the worked example for token savings in the Claude Cookbook Skills tutorial of October 14, 2025. Skills are a beta Claude API feature that loads packaged instructions on demand. With Skills, the initial overhead is minimal metadata, and about 5,000 tokens are added only when the Excel skill is invoked. Without Skills, explaining all Excel features upfront takes about 8,000 tokens. The cited 98% savings applies only to the initial context, because the full instructions load once a skill is used.